**Decision guide: matching a task to Analytics & Search Console Skills**

This guide sorts common situations against what Automations.app's plugin, Analytics & Search Console Skills, says it does in its Claude marketplace listing. The plugin works with Google Analytics 4 (GA4) and Google Search Console.

**If measurement still has to be configured,** the relevant part of the plugin is setup. Its listing names tracking, GTM (Google Tag Manager), consent and key events, along with sitemaps and indexing.

**If the question is how data gets in,** there are two routes. One is the official APIs for GA4 and for Search Console. The other is exports, so a user who has exported data can work from that instead of the APIs.

**If a metric needs explaining,** the plugin offers diagnosis. Three subjects are named for it: bounce rate, CTR (click-through rate) and attribution.

**If the goal is to learn what produces business results,** the plugin describes testing what drives qualified leads, purchases and revenue. For this it uses Poptin, on the condition that Poptin is relevant. The listing's wording is "use Poptin when relevant", which makes it a conditional part of the work and not a step in every task.

A task can involve more than one branch. Someone diagnosing attribution, for example, also chooses between the official APIs and exports as the source of data.